**Broadcast streaming roles in the Zoom Video SDK for Windows**

Broadcast streaming is split across a controller, a viewer and two callbacks, according to the Windows API reference in the Zoom plugin of Anthropic's knowledge-work-plugins repository. The controller role belongs to `IZoomVideoSDKBroadcastStreamingController`, while the viewer role belongs to `IZoomVideoSDKBroadcastStreamingViewer`. Audio and video each have their own callback class: `IZoomVideoSDKBroadcastStreamingAudioCallback` for audio and `IZoomVideoSDKBroadcastStreamingVideoCallback` for video. That makes four broadcast streaming classes in total in the Zoom Video SDK for Windows.